Marta supports a studio where half the staff work in Zsh and half in PowerShell. She had been posting the approved model names in a chat channel and asking people to type them by hand.

Claude Code on Google Cloud's Agent Platform (formerly Vertex AI) can hold those choices itself. Marta pins each alias (`opus`, `sonnet`, `haiku`) by setting the matching `ANTHROPIC_DEFAULT_*_MODEL` environment variable to a specific Agent Platform model ID. In Bash or Zsh:

```bash
export ANTHROPIC_DEFAULT_OPUS_MODEL='claude-opus-4-8'
export ANTHROPIC_DEFAULT_SONNET_MODEL='claude-sonnet-5'
export ANTHROPIC_DEFAULT_HAIKU_MODEL='claude-haiku-4-5@20251001'
```

In PowerShell:

```powershell
$env:ANTHROPIC_DEFAULT_OPUS_MODEL = "claude-opus-4-8"
$env:ANTHROPIC_DEFAULT_SONNET_MODEL = "claude-sonnet-5"
$env:ANTHROPIC_DEFAULT_HAIKU_MODEL = "claude-haiku-4-5@20251001"
```

Once the pins are set, she can also hide older versions from the `/model` picker, the menu in which users choose a model.